Before trimming add-ons across a dozen Slack setups, a library network's administrator asks whether the change can be undone. One add-on was restricted to certain staff after it was set up.

With the Claude Tag API (beta, for Claude Enterprise organizations only), undoing is conditional. A Bundle is the set of instructions and access attached to Slack channels or workspaces. The API can restore a plugin removed from a Bundle only if the organization has no restriction on changes and the plugin still meets the conditions for adding plugins.

A `not_available` setting chosen by an administrator, or a group's own setting, fails those conditions. You might need to clear them, which can make the plugin available to more members. Record the settings first, clear them, add the plugin through Update Bundle Plugins, and restore the settings after it is back in every Bundle.